The identifier `my-plugin:review:security` in Claude Code reflects where a subagent's file sits: `my-plugin` is the plugin, and `review` is the subfolder holding `security.md`, giving the path `agents/review/security.md`. Folders appear in the identifier like this only for plugin subagents. In project scope (`.claude/agents/`) and user scope (`~/.claude/agents/`) they are left out. Claude Code searches plugin `agents/` directories recursively and builds each subfolder into this scoped identifier.